**Q: Can I just paste my personal access token into all my local MCP servers?**

No. A personal broad-scope token should never be reused across Model Context Protocol (MCP) servers. Issue every server a token of its own, with the smallest scope that lets it do its job. If a server works on one repository, for example, give it a fine-grained access token limited to that repository instead of your account-wide token. A leak is then contained to that narrow scope, and the token is revocable. Supply each token through that server's per-server configuration in your MCP client, so other servers don't see it.